`inferenceBedrockSsoRegion`, or a profile's `sso_region`, supplies the `<sso-region>` value in two hosts that Claude Desktop on third-party (3P) uses with Amazon Bedrock: `portal.sso.<sso-region>.amazonaws.com` and `oidc.<sso-region>.amazonaws.com`. They handle IAM Identity Center sign-in and token refresh for in-app AWS sign-in and for named profiles that use IAM Identity Center. This region can differ from the inference region. Separately, `sts.amazonaws.com` and `sts.<region>.amazonaws.com` are needed for STS token exchange with profile auth only.